**Q: We have developers running Claude Desktop Code sessions inside WSL, and our corporate proxy does TLS inspection. Anything to prepare before rolling out the January 2027 update?**

Yes, install the proxy's certificate in the WSL distribution before you update. Claude Desktop v20.24353.0, released on 2027-01-05, changed Code sessions in WSL (Windows Subsystem for Linux) to use the proxy named by the `egressProxyUrl` or `egressProxyPacUrl` setting.

The certificate step applies when the proxy inspects TLS, as yours does. The place to install it is the WSL distribution itself, and the order matters: certificate first, then the update to v20.24353.0. For a proxy that doesn't inspect TLS, the release called for no certificate step.